Job candidates using Priya's interview portal want to check their camera and microphone in a waiting screen before the call. The `ZoomVideo` module of the Zoom Video SDK for Web has static methods that fit, as listed in the partner-built Zoom plugin's API reference for Claude. `getDevices(skip?)` enumerates media devices and returns `Promise<MediaDeviceInfo[]>`. `createLocalVideoTrack(id?)` returns a `LocalVideoTrack` and `createLocalAudioTrack(id?)` returns a `LocalAudioTrack`; both create local tracks meant for preview. `preloadDependentAssets(path?)` preloads the SDK's assets and returns nothing. The question mark marks each argument as optional, so all four can be called without one.

```typescript
ZoomVideo.preloadDependentAssets();
const devices = await ZoomVideo.getDevices();
const videoTrack = ZoomVideo.createLocalVideoTrack();
const audioTrack = ZoomVideo.createLocalAudioTrack();
```